**Does a savings comparison between two Claude configurations fall apart if the eval harness prices cached tokens differently from the API bill?**

The comparison survives as long as both arms use the same accounting, but the percentage moves. In a measured frontier-hard migration, the winner read -46% against the same model at high effort and -43% against the old-model baseline, both from the harness's own token ledger. Re-pricing both arms the way the Claude API bills cached tokens, using exact token counts from the cache breakpoints, made the reductions a few points smaller, about -40% against the baseline. The arms compare like-for-like under either method. State which billing basis a figure uses, and check how your ledger prices cache reads and writes before quoting absolute costs.